**How to nudge Claude for one step of a tool loop**

After a test run returns, a coding agent may need an instruction that matters for the next step only. Injecting the text and stripping it later is an edit to history, which invalidates later reasoning on Claude API models with preserved thinking, such as Claude Fable 5.2. Append this right after the relevant `tool_result` message instead:

```json
{"role": "system", "clear_at": "next_user_message", "content": "Fix the failing test before editing other files."}
```

Avoid following every tool result with a reminder of any form when the model is Sonnet 5.5. The mechanism is called a turn-scoped system message and needs beta `mid-conversation-system-clear-at-2026-08-21`.